**I thought the Go tool runner couldn't stream. Do I need my own loop for that?**

*My app uses Claude with tools through the Go SDK, and I want streamed responses. I assumed the automatic runner only hands back finished messages.*

That assumption is mistaken, because a streaming variant exists. The tool runner is the Anthropic Go SDK's beta helper that manages the tool use loop automatically. For streaming, create the runner with `NewToolRunnerStreaming()` and iterate over it with `AllStreaming()`.

The names parallel the non-streaming versions. `NewToolRunner()` creates the ordinary runner, whose `All()` iterator yields each message in the conversation, while `NewToolRunnerStreaming()` and `AllStreaming()` are the pair to use for streaming. Wanting streamed output is therefore no reason to write a manual loop.